Output can lack Anthropic's text watermark, which marks text as AI-generated, even when the developer's own code never sets a sampling parameter. The cause may be a framework or client library that fills in `temperature`, `top_p`, or `top_k` with a non-default value. This matters for Claude Opus 4.6, Claude Sonnet 4.6, Claude Opus 4.5, Claude Sonnet 4.5, Claude Haiku 4.5, and Claude Opus 3 (model access on request). When the watermark is needed, look in two places, the tool's settings and the outgoing request body, and take out any of those parameters that it supplies.